An ecologist named Wen gets tidy, confident statistical answers from an AI and cannot tell how they were reached. He redoes each analysis by hand to be sure, which cancels the time he saved, and he has never dared to hand over more than one step at once.

AI Fluency for Scientists (beta), a Claude Academy course, addresses this directly. It names three things a learner will be able to do by the end:

- Ask for answers that can be checked, with the code, assumptions and sources shown.
- Hand off a whole workflow, and test whether the result can be trusted.
- Get help analyzing sensitive data without sharing the data.

The first skill lets Wen inspect how an answer was produced, and the second takes him from single steps to a full workflow with a test of its output.